The on-call notes for a dry-cleaning pickup service were written while testing on `claude-sonnet-5-6`. A second region runs `claude-sonnet-5-5`, and there a garment type arrives as `Shirt` where the code expects `shirt`. The notes say nothing about it.

The service uses structured outputs on the Claude API, with an enum (a fixed list of allowed values) for garment type. Troubleshooting this feature depends partly on the model generation. Some causes differ on Claude 5.5 and earlier models, and enum values with different capitalization are one of them.

The first step in the notes should be to record which model served the request. Other advice splits along the same line. Reducing optional parameters is an added remedy for overly complex schemas on Claude 5.5 and earlier, and the `schema_enforcement_failed` stop reason can report a mismatch on models later than Claude 5.5.